# Troubleshooting the SDK message thread helper

These entries cover the helper that Anthropic's SDKs provide for message threads, a Claude Messages API beta (header `message-threads-2026-08-12`) in which the server briefly keeps the conversation and each turn uploads only new messages.

**My code broke out of a stream early. What does the thread need?**
The helper saves a streamed response when `message_stop` arrives, so reading to the end is the normal path. After an early exit, end the stream to release the thread for its next turn. Call `Close` in Go and `close()` in PHP, Ruby or Java. In C#, dispose of the enumerator; exiting `await foreach` takes care of it. In TypeScript, exit the loop or call `abort()`. In Python, exit the `with` block.

**After a streamed turn, the last message is the previous answer or is missing.**
Check whether the turn was refused. Following a refusal, `thread.LastMessage` (C#), `thread.LastMessage()` (Go), `thread.lastMessage()` (Java) and `$thread->lastMessage()` (PHP) give the earlier turn's response, or nothing when no earlier turn exists. Detect the refusal in the events that the stream emits.

**The helper won't send a turn after I changed `system` or `tools`.**
That is expected once the thread has received a response. The API likewise rejects changes to fixed fields, whose values must match those stored with the thread. Either create a new thread from the helper's params (its fields plus the full conversation), or fork the thread and apply the update before the fork's first turn.

**A thread created from the params has too many cache breakpoints.**
A thread started that way sends each message exactly as you supplied it, including every `cache_control` breakpoint. The limit is 4. An oversized request can fail with a 400 error such as "thread: a maximum of 4 blocks with cache_control may be provided when `thread` is set. Found 5." Remove breakpoints until 4 or fewer remain.